**Q: I do home repairs in one county. What shape should a local service ad take, according to the ad-manager skill?**

The ad-manager skill in Anthropic's Small Business plugin gives Claude a four-part structure for local service ads.

1. Say who the ad is for, in their own words. A named local group such as "Bergen County homeowners" beats "valued customers."
2. Name the actual problem, and be specific. "AC quit in the middle of a heat wave" beats "HVAC issues."
3. Say what happens next, as a real, small step.
4. Give one call to action, the line asking the reader to do something, rather than three.

The skill's worked example uses the same single call to action, "Book a time," on all three of its variants.